**Tool reference: accounts, attachments and bank feeds in the Intuit QuickBooks Plugin for Claude**

The Intuit QuickBooks Plugin's listing in the Claude marketplace names its tools, and each name begins with the area it covers. The plugin's bookkeeping work includes connecting bank and card accounts, categorizing and matching transactions as they arrive, reconciling every account to its statement, and keeping the chart of accounts, products, customers and vendors current.

*Accounts (prefix `accounts_`), five tools:*
- `accounts_balances`
- `accounts_create`
- `accounts_get`
- `accounts_search`
- `accounts_update`

*Attachments (prefix `attachments_`), three tools:*
- `attachments_delete`
- `attachments_search`
- `attachments_upload`

*Bank feed (prefix `bank_feed_`).* This group has the most names on the listing. It includes:
- `bank_feed_categorize`
- `bank_feed_get_match_candidates`
- `bank_feed_list_connections`
- `bank_feed_list_transactions`
- `bank_feed_review`
- `bank_feed_sync`
- `bank_feed_transaction_import_start`
- `bank_feed_undo`

*Bank feed rules.* Four of the `bank_feed_` tools concern rules, one each for creating, listing, updating and deleting:
- `bank_feed_create_rule`
- `bank_feed_list_rules`
- `bank_feed_update_rule`
- `bank_feed_delete_rule`

Comparing the names across groups shows some differences. Both the account and attachment groups have a search tool. A delete tool appears among the attachment and rule names, while the five account names cover balances, create, get, search and update.